**What Claude Code can read after a developer approves the sign-in**

To apply an organization's Enterprise Admin Console settings, Claude Code in the terminal needs read access to the Claude Desktop configuration meant for the developer, **Connection** settings included. It gains that access, together with access to the developer's profile, once the developer approves the sign-in in a browser. Running a model is outside what the approval grants. The credential that carries this access is the token Claude Code receives at sign-in.